# Compliance Settings and the Compliance API switch

An organization on the Claude API has a resource called Compliance Settings, and its `state` field reflects whether the Compliance API is enabled. The resource is changed with the Update Compliance Settings endpoint, `POST /v1/organizations/compliance_settings`, which is listed in the beta part of the Claude API reference.

Two values are possible for `state`, and each one controls two things at once. With `enabled`, the Compliance API is turned on and the capture of organization activity events begins. With `disabled`, the Compliance API is turned off and the capture of organization activity events stops as well.

| Value of `state` | Compliance API | Organization activity events | Access Transparency events |
|---|---|---|---|
| `enabled` | On | Captured | Captured |
| `disabled` | Off | Not captured | Still captured |

The last column shows the one exception to the rule that `disabled` turns capture off. Access Transparency events continue to be captured during a period when the Compliance API is disabled. When the organization enables the Compliance API again, the Compliance API activity feed returns those events. A disabled period therefore affects the two kinds of events differently: ordinary organization activity events are not captured during it, while Access Transparency events from that period appear in the feed after re-enabling.

Automated provisioning never disables compliance settings, so it is not a process that moves an organization's `state` from `enabled` to `disabled`. A request to turn the Compliance API off can also be refused, with HTTP 400 and the error code `compliance_api_in_use`, when the organization has a feature that requires the Compliance API.